The Commercial Terms of Service, the Service Specific Terms, and the Internal use only terms are all examples of a customer's agreement with Anthropic. That agreement is what governs access to one of the beta offerings for Claude: anyone checking its release status or legal basis will find that Enterprise Frontier Safeguards (EFS) is in beta and is provided under it.